**Q: A coworker told me that `argument-hint` is the summary of a Claude Code slash command for /help. Is that the right field?**

That job belongs to a different field. In a Claude Code slash command's frontmatter (the YAML block at the top of the command file), `description` holds the brief description for /help, for example `"Review code for issues"`. The `argument-hint` field documents the arguments that the command takes, with a value such as `[pr-number] [priority]`. Both appear in the frontmatter quick reference of the plugin-dev command-development skill, whose best practices say to always use argument-hint to document arguments. Together the two example values look like this:

```markdown
---
description: "Review code for issues"
argument-hint: [pr-number] [priority]
---
```